The PubMed connector gives Claude real-time access to the latest available data from the NCBI databases, and PubMed itself is updated daily with new research. Everything it returns comes from official NCBI sources: PubMed (the National Library of Medicine's MEDLINE database), PubMed Central, and the NCBI E-utilities API. One caveat applies: the data may not reflect the most current or accurate data available from the National Library of Medicine (NLM).